**Writing a switch over an agent run's current state**

Four branches cover every state of an agent run in Claude Managed Agents. The agent may be actively working (`running`), stopped and awaiting input or paused at its budget cap (`idle`), waiting to be picked up again after a retryable error (`rescheduling`), or irreversibly ended by completion or an unrecoverable error (`terminated`). These strings come from the `status` field of the session, which is the object that represents one agent instance running within an environment.